Claude Cowork isn't the right tool for carrying out anything a user wouldn't trust a smart, quick colleague to do unsupervised. Sending a legal document to a counterparty falls in this category, as do posting a public announcement and pushing a customer-facing change. Claude can still prepare this kind of work in Cowork, but the user should be the one who ships it.